**Briefing for security leaders: seeing and detecting what AI agents do**

This briefing covers the position that Anthropic's guide "Zero Trust for AI agents" takes on visibility and detection.

**Prevention and visibility are separate jobs.** Access controls prevent unauthorized actions, while observability reveals what actually happened. An organization that lacks comprehensive logging and audit trails cannot verify that its access controls worked as intended, cannot investigate incidents and cannot demonstrate compliance. The guide sets the standard for effective observability higher than a record of actions: it should also capture why agents acted and who authorized them.

**Two metrics come first.** Before spending anywhere else on detection, Anthropic advises instrumenting dwell time and coverage. Dwell time is how long passes between an anomaly occurring and a human becoming aware of it. Coverage is the fraction of alerts that actually get investigated. The guide says AI-assisted automation has its greatest leverage on these two numbers, and that they matter most when exploit windows shorten.

**The top logging tier shows the present.** In the guide's three-tier scheme of Foundation, Enterprise and Advanced, Advanced action logging streams logs in real time to a SIEM, a centralized security monitoring system. Agent activity is correlated with other security events there, and suspicious patterns raise real-time alerts. The organization can then see what is happening currently and identify trends, in addition to knowing what has happened.

**Data still needs interpretation.** Observability captures agent activity, and behavioral monitoring decides whether that activity is normal or suspicious. Detecting compromise requires an understanding of baseline behavior and the ability to identify deviations from it. Effective monitoring, in the guide's account, moves from reactive investigation to proactive threat detection.